The before/after examples in the brand-voice-enforcement skill of the Brand Voice plugin (a Tribe AI plugin for Claude Cowork) are built around a fictional B2B SaaS company and serve as illustration. The file that holds them, before-after-examples.md, instructs Claude: "During enforcement, replace all specifics (data points, product names, metrics) with data from the user's actual brand guidelines and context." Figures in the samples, such as a 23% pipeline loss or an 18% jump in win rate, belong to the made-up company.